# How to prepare a Claude Managed Agents session before its first run

A clear task is not enough for a Managed Agents session, which is a single run of a stored agent configuration. If a tool, credential, data mount or piece of context is absent, the session finds out partway through, flails and gives up. These steps close such gaps before you create the session.

1. **Confirm that the agent exists.** Session creation requires an existing agent's ID. If there is none, call `POST /v1/agents` and set `model`, `system`, `tools`, `mcp_servers` and `skills` there as top-level fields.

2. **List the actions in the task.** Match each one to a configured tool or MCP server. An action without a match is a gap to fix now.

3. **Give every MCP server a credential.** Entries in the agent's `mcp_servers` array contain `{type, name, url}` and no auth. Secrets are stored in a *vault*, a separate resource for credentials. Add them with the SDK's beta method `client.beta.vaults.credentials.create`, then attach the vault to the session through `vault_ids`. For OAuth, Anthropic uses the stored refresh token to refresh tokens automatically.

4. **Cover services that are not MCP servers.** A CLI, an SDK or a direct API call can use an `environment_variable` credential in a vault. The real value is substituted at egress, as traffic leaves the sandbox. Inside the sandbox only a placeholder is visible, unless a service sends the secret back.

5. **Decide where tools execute.** Set the environment's `config.type` to `"cloud"` for a container on Anthropic's infrastructure, or to `"self_hosted"` to run tool execution on your own.

6. **Check files and hosts.** Each file the task names has to be mounted, and each host it names has to be reachable.

Once every step passes, create the session with `POST /v1/sessions`.